Sam maintains a growing list of text patterns meant to spot whether an ad carries a "drink responsibly" style message. New phrasings slip past it, and no pattern can tell how old a person in a picture looks.

For clauses that need judgment, the Claude Cookbook guide "Content policy enforcement with Claude" (Python) uses derived fields. When Claude compiles the policy, it can create a field whose `judge` instruction is a precise yes/no question. The question is answered in the same single extraction call as every other field, and rules reference it like any other, so the rule engine never calls a model.

The sample compile in the guide, published August 13, 2026, produced six, including `responsible_drinking_message_present`, `depicted_person_apparent_under_25`, `guaranteed_winnings_or_risk_free_bet_claim` and `credit_terms_shown`. The trade-off for Sam is that more of the decision rests on model judgment. The sample policy is synthetic and isn't compliance guidance.